`uitoolkit.getClient()` returns the raw Video SDK client that sits underneath the Zoom Video SDK UI Toolkit, Zoom's pre-built video interface. The Zoom plugin's pre-built video UI guide presents it as an option for developers who need more customization than the toolkit provides. Alongside it, the guide uses `uitoolkit.on` with the `user-added` event to illustrate listening to the 80+ raw SDK events.

```javascript
const client = uitoolkit.getClient(); // Get raw Video SDK client
uitoolkit.on('user-added', (payload) => {
  // Listen to 80+ raw SDK events
});
```